**Order and time: why batches treat the prompt cache differently**

Two things decide whether a Claude API request can reuse a cached prompt prefix. An earlier request must already have written the entry, and the entry must still be alive when the later request starts. A prefix is the opening stretch of a prompt that several requests share, such as a long system prompt or a reference document.

The Message Batches API accepts prompt caching, yet it weakens the first condition. Requests in a batch run asynchronously, may run concurrently, and may be processed in any order, so nothing ensures that the request that writes the prefix runs before the ones that could read it. Cache hits in batches are therefore offered on a best-effort basis rather than guaranteed.

Batches strain the second condition as well. A batch request commonly takes between 5 minutes and 1 hour to complete, which can outlast the default 5-minute cache lifetime. The 1-hour cache is typically the better fit for that reason.

The most cost-effective use of the 1-hour cache restores the order by hand. After gathering the requests that share a prefix, the developer submits a batch holding a single request that contains the prefix and a 1-hour cache block. That request writes the prefix to the 1-hour cache. The remaining requests go in as soon as this first job is complete, and the developer has to monitor the job to know when that moment arrives.